**Recovering half a paragraph after the final response**

A user watched Claude write most of a chapter, the turn stopped mid-paragraph with no token to continue, and the response's `content` doesn't include that chapter. The text is still available for display. A streaming client already received it in the block's stream events, and the response also reports it in a separate field, `incomplete_content`. Check the stop first: showing the partial output is allowed unless `stop_reason` is `refusal`. Code should also tolerate an empty `content` array here. This behavior is part of Resumable Messages, in beta on the Claude API with the header `resumption-2026-10-08`.